**Q: Hi! I saw a POST to something called calendarList in Zoom's Calendar API. I figure that's how you make a brand-new calendar for a user?**

It isn't. The Calendar reference in the partner-built Zoom plugin (anthropics/knowledge-work-plugins) describes POST `/calendars/users/{userIdentifier}/calendarList` (`InsertcalendarList`) as inserting an existing calendar into the user's own calendarList. A new secondary calendar is created with POST `/calendars` instead. GET on the calendarList path (`ListcalendarList`) lists the calendars in that list. For one calendar in the list, `GetcalendarList` gets it, `PatchcalendarList` updates it and `DeletecalendarList` removes it from the list:

```
GET    /calendars/users/{userIdentifier}/calendarList/{calendarId}
PATCH  /calendars/users/{userIdentifier}/calendarList/{calendarId}
DELETE /calendars/users/{userIdentifier}/calendarList/{calendarId}
```